**Comparing the four practice areas in the legal-clinic template table**

Part 5 of the `cold-start-interview` skill, in the legal-clinic plugin of the anthropics/claude-for-legal repository, is allotted 1-2 minutes and puts one question to the supervising professor for each practice area the law school clinic handles: what are the 3-5 documents students draft most often? The answers form the template set for `/draft`, the plugin's command for first drafts. The skill offers this table of common documents:

| Practice area | Common documents |
|---|---|
| Immigration | Asylum application (I-589), motion to change venue, client declaration, FOIA request |
| Housing | Eviction answer, demand letter, repair request, motion to stay |
| Family | Protective order petition, custody motion, financial disclosure |
| Consumer | Debt validation letter, FDCPA demand, answer to collection suit |

Immigration and housing each have four entries, while family and consumer have three apiece. Motions appear in three rows: the motion to change venue for immigration, the motion to stay for housing and the custody motion for family practice. Both housing and consumer include an answer, one to an eviction and the other to a collection suit, and both include a demand, a demand letter in housing and an FDCPA demand in consumer work.

Whether a document makes the professor's list has a practical effect. A listed document becomes a template that `/draft` can start from, and an unlisted one falls back to a generic first pass. Where the professor already has templates, the skill tells Claude to ingest them. Where none exist, Claude is to note which ones need to be built.